**Our tickets are messy free text. Do I have to engineer features before Claude can sort them?**

Extensive feature engineering is a demand of traditional ML models, which often struggle with unstructured data. Feature engineering means hand-building structured inputs from raw text so that a model can use them. Claude's advanced language understanding lets it classify a support ticket accurately from its content and context, without relying on strict ontological structures, meaning rigid formal schemes of categories and their relationships. Needing to handle complex, unstructured text is one of the key signs that a large language model such as Claude, called through the Claude API, fits a ticket routing task better than a traditional ML approach.